When a particular desk can't be booked, a user may want to know why. Claude can check specific desks in the Robin workplace platform and report the policy reason for any that are not bookable. If the user has no desk in mind, Claude can instead look for a free one on any floor, for a whole day or a time window, narrowed by amenities if the user likes. These abilities come from the Robin (Workplace) integration.